When a customer asks about opening hours, the return policy or the services on offer, the answer is standardized and the information is already documented. Work like this, along with any clear and repeatable process, has its own place in the "Mapping automation opportunities" exercise of the Claude Academy course AI Fluency for Small Businesses. Learners sorting their tasks there put it in the category "AI can handle".